When a garden center's requests in a plant-care chatbot start being refused for lack of credit, the chatbot's developer buys more credit for his own Claude organization and retries. The requests, still marked for the garden center to pay, fail again.

He topped up the wrong account. With Linked billing, a beta feature of Claude Platform OAuth, what can pay for a request depends on the organization that is billed. When your app bills a customer, that is the customer's organization. When another company's app bills you, it is your own organization. If Anthropic can't bill the customer, the Claude API refuses the request and never bills the app operator instead.

The garden center can buy credit in the Claude Console for its organization, or the developer can resend the requests with `bill_to` set to `self` and pay for them himself.